**Creating `.env` beside `docker-compose.yml`**

`.env`, placed beside `docker-compose.yml`, is where Compose finds the secrets of the self-hosted Claude Managed Agents stack. If an earlier run left one there, keep it and don't recreate it. Otherwise, generate it:

```bash
(umask 077; set -C; cat > .env) <<EOF
CMA_PG_USER=cma_server
CMA_PG_PASSWORD=$(openssl rand -hex 32)
ANTHROPIC_API_KEY=sk-ant-...
CMA_SERVER__API_KEY=$(openssl rand -hex 32)
CMA_STORE__CREDENTIALS_ENCRYPTION_KEY=$(openssl rand -base64 32)
EOF
```

One value remains a placeholder. Open the file in an editor and replace `sk-ant-...` with your real Claude API key.